Sonnet 5.6 and Sonnet 5.5 executors build on the advisor list of Claude Opus 5.6 in the Claude API's advisor tool (beta). An executor performs the task, and an advisor is the model it consults. The Opus 5.6 list has nine entries: Claude Mythos and Claude Fable 5.2, 5.1 and 5, plus Claude Opus 5.6, 5.5 and 5. A Claude Sonnet 5.6 executor accepts those nine and `claude-sonnet-5-6`, for ten. A Claude Sonnet 5.5 executor accepts all ten and `claude-sonnet-5-5`, for eleven.